**The Claude GitHub App asks for more permissions than I'd expect from a PR reviewer. Does Code Review really use all of them?**

It doesn't. The permissions you approve when installing the Claude GitHub App go beyond what a Code Review review uses. That same permission set is shared with other Claude features, GitHub Actions being one example, which is why the request looks wide for reviewing pull requests. Approving the requested permissions is still a step of the install. You do control the app's reach across repositories: during the install on GitHub, you choose which repositories in your GitHub organization the app can access.